**`NoMethodError` for `clear_at` on a beta message in Ruby**

*I loop over all beta messages and read `clear_at`. It returns `nil` when it doesn't apply, right? So why the `NoMethodError`?*

That was the behavior before v2. In Ruby SDK v2, which uses Claude API version `2026-10-21`, each message role has its own class, and `BetaSystemMessageParam` is the only one that has `clear_at` and `output_config`. On a user or assistant message these two used to give you `nil`. They now raise a `NoMethodError`. Change the loop so that it reads them from system messages alone. `message.role` still returns the role, so you can check it first.